**Diagnosing a 400 response when listing skills in the Claude API**

When a call to `GET /v1/skills` (List Skills) in the Claude API fails with HTTP status 400, the place to look in the response body is `error.details.error_code`. Two values are defined there for this endpoint, both tied to status 400: `organization_on_hold` and `claude_code_key_creator_not_member`. Error handling should cover more than those, because the general HTTP errors shared by every method can occur on this call too.